# Self-check: the `managed-agents-onboard` command

These questions cover the `/claude-api managed-agents-onboard` command, which helps a developer get started with Claude Managed Agents, Anthropic's hosted agent product. Try each one before reading its answer.

**1. What happens when the command is typed with nothing after it?**

```
/claude-api managed-agents-onboard
```

An onboarding interview begins. It starts with the developer describing the task and moves on to the agent, the environment the agent runs in, and a live test session.

**2. The interview ends with a "session". What does the word mean?**

In Claude Managed Agents, each run of an agent is a session. The test session is a real run of the agent that was just defined.

**3. True or false: adding a URL gives the interview some extra background reading.**

```
/claude-api managed-agents-onboard https://...
```

False. The page at that URL replaces the interview. Someone who wants to be interviewed leaves the URL off.

**4. What kind of argument is `deep-researcher` here?**

```
/claude-api managed-agents-onboard deep-researcher
```

It is the name of a quickstart template. Given such a name, onboarding proceeds from that template.

**5. A developer runs the bare command without knowing that templates exist. Is the chance to use one lost?**

No. Once the job has been described, a template that fits it is offered one time before the interview goes on.

**6. Match each argument to its starting point.**

No argument starts from the developer's own description. A URL starts from the page it names. A quickstart name starts from the matching template.